**Q: I'm writing a Windows desktop app on the Zoom Video SDK. Is there a full, start-to-finish example of joining a session anywhere in Anthropic's plugin repos?**

Yes. Anthropic's knowledge-work-plugins repository on GitHub contains a partner-built Zoom plugin, a Claude plugin for planning, building and debugging Zoom integrations. Its video-sdk skill has a Windows example titled "Session Join Pattern", at `partner-built/zoom-plugin/skills/video-sdk/windows/examples/session-join-pattern.md`. The example gives a complete C++ file, `main.cpp`, described as "Complete working code for initializing the SDK and joining a session." That file covers the delegate class that receives SDK callbacks, loading settings from a config file, SDK initialization, the join call, the Windows message loop and cleanup.